Sending tab state on nearly every successful result is free with the browser use tool (`browser_toolset_20260801`) on the Claude API, because identical state is skipped on later results. When the state is new and the result includes text, Claude reads the current tabs a blank line below that text and has no need to call `list_tabs`. The application's part is to supply the structured `browser_state` block and never to write the summary itself. The text that the API generates from the block is called the `Tab Context` footer.